"Tell me about the important bugs" leaves the reviewer to guess where important begins. A better instruction lists what must be reported, namely bugs that could lead to incorrect behavior, a test failure, or a misleading result, and limits omissions to nits such as pure style or naming preferences. Spelling out the bar this way is the approach to take when Claude Opus 4.8 is meant to self-filter its code-review findings in a single pass.